**`managed-agents-2026-04-01` and session budgets**

The `managed-agents-2026-04-01` beta header is the standard header for Claude Managed Agents, and session budgets (spend caps on a single session) ride on it. In the Python SDK there is also a version requirement: the `budget` parameter and the cost fields on `session.usage` need `anthropic>=0.121.0`.

```python
# pip install -qU "anthropic>=0.121.0"
import anthropic

BETAS = ["managed-agents-2026-04-01"]
client = anthropic.Anthropic()
```

The `BETAS` list is passed as `betas=BETAS` on Managed Agents calls such as `client.beta.sessions.create`.